Turning off thinking is a Claude Platform option for Messages API requests. Thinking is the reasoning that Claude does before it responds, and with it turned off Claude answers the request without reasoning first. The gain is speed and a smaller token count on short, routine tasks. The cost is lower quality on tasks that have several steps. The option is set through `thinking.type`, and it works only on the Claude models that allow it.